A subtitle-translation studio runs Claude jobs in two places. On its cluster, the identity provider's JWT is mounted as a file and replaced periodically. On a second platform, the JWT arrives only as an environment value. The developer has started writing a wrapper to make the two look alike.

Workload Identity Federation in the Anthropic SDK already has a variable for each case, and one of the two is needed. For the cluster:

```bash
export ANTHROPIC_IDENTITY_TOKEN_FILE="/var/run/secrets/anthropic.com/token"
```

The SDK rereads that file on every token exchange, so a projected token that rotates on disk is always current. For the platform that injects the token as an environment variable rather than a file:

```bash
export ANTHROPIC_IDENTITY_TOKEN="eyJhbGciOiJSUzI1NiIs..."
```

This second variable holds the literal JWT string, while the first holds a filesystem path.